**Q: I've used Anthropic's SDKs for years. If I install one of the new major releases, I assume I still have to opt in to API version 2026-10-21 myself. Is that right?**

No, that is mistaken. According to Anthropic's changelog, the new major versions of the client SDKs and of the ant CLI send API version 2026-10-21 by default. Installing a release such as Python SDK 2.0.0, TypeScript SDK 1.0.0 or ant CLI 2.0.0 therefore makes 2026-10-21 the API version that gets sent without any opt-in step. For the move to that API version, Anthropic provides a migration guide that walks users through the upgrade.